SEP-2148, "MCP Contributor Ladder" (created 2026-01-15), gives five reasons for the Model Context Protocol project to have a ladder. Contributor development calls for a visible path from first contribution to project leadership. Trust building means that merge rights and other high-privilege responsibilities are earned over time. The remaining three are organizational diversity, scalability and recognition of contributors' effort. The SEP warns that without a ladder, advancement decisions become ad-hoc, potentially inconsistent and opaque to the community.